Customer-managed encryption keys (CMEK) on the Claude Platform are set up in two steps. First, the organization asks its Anthropic account team for access. After that, an admin attaches a key to each workspace. The admin has two ways to make the attachment: through the Claude Console or with the Admin API.